**More than 200 access requests from outside a trial**

More than 200 Money Forward engineers who belonged to teams outside a tool trial asked for access after the participants posted their results. They could see those results because the trial ran in a channel open to every employee. Anthropic's case study calls this adoption bottom-up: engineers pulled the tool into their own workflows after watching colleagues become more productive. The tool under trial was Claude Code.